A systems administrator at a university press sends Claude Code rules for the web team and gets a `200` response. The next morning the developers report that nothing is different.

The likely cause is the organization's mode. In `organization` mode, a write to `POST /v1/organizations/claude_code/managed_settings/rbac_groups/{rbac_group_id}` changes no member's settings. The RBAC Group's settings affect members only once the organization switches to `rbac_groups` mode, which also lets her prepare groups ahead of the switch.

She should set the default settings before switching. Once a group has settings, the switch no longer copies the organization settings into the default settings, and members in no RBAC Group in `rbac_group_order` (the ordered list of groups) would receive no settings. The Claude Code Managed Settings API is in beta, limited to Claude Enterprise organizations, and requires the header `anthropic-beta: ce-claude-code-managed-settings-2026-10-06`.